Every prepared test passes for the rebooking helper at a ferry operator, but the developer wrote all of those tests himself. The ticket-desk staff who will rely on it have never seen it.

His helper is an Agent Skill, a set of instructions in `SKILL.md` with supporting files that Claude loads as needed. Anthropic's pre-sharing checklist treats evaluations as only part of testing. It separately asks that the Skill be tested with real usage scenarios, and that team feedback be incorporated if applicable.

Here that means running the Skill on the kind of requests the desk really receives, such as a family moving a car booking after a cancelled sailing. It also means letting colleagues try it and revising the files based on what they report. Team feedback is conditional on being applicable, while the real-usage item has no such condition. Neither replaces the minimum of three evaluations or testing with Haiku, Sonnet and Opus.